A spreadsheet at a trivia-night app compares two places where its Claude agent could run scoring scripts: Anthropic's cloud sandboxes or the team's own server. One row lists HIPAA status, and an engineer has typed "probably changes?" in the own-server column.

The own-server option is the self-hosted sandbox feature of Claude Managed Agents, which is in beta and requires the `managed-agents-2026-04-01` header. It relocates tool execution to infrastructure that you control, while Anthropic continues to run the agent.

Both cells in that row should read "Not eligible." HIPAA ineligibility applies to all Managed Agents sub-features, and self-hosted sandboxes are one of them, so relocating the scripts has no effect on it. The Legacy ZDR exception for self-hosted Managed Agents belongs in a zero data retention row and does not touch HIPAA.